Product specs reach Hannah, a QA engineer, as Word files and PDFs. To get them in front of Claude Code she opens each one, copies the text, repairs the formatting and pastes it into the terminal.

A custom MCP server replaces that routine. MCP, the Model Context Protocol, lets Claude Code use tools provided by outside programs called servers. Hannah can build a server with a tool named `document_path_to_markdown`, which lets Claude read PDF and Word documents and convert their contents to markdown. If the server starts with `uv run main.py`, she registers it like this:

```bash
claude mcp add documents uv run main.py
```

She then asks in plain language: "Convert the tests/fixtures/mcp_docs.docx file to markdown". Claude automatically uses the custom tool to read the document and returns the converted content.